**Q: Production bug on Railway. What can Claude see through the Railway connector?**

Through the Railway connector, Claude can list your projects, services, and deployments, and it can check the live status of an environment. It can also pull three kinds of logs: build logs, deploy logs, and HTTP logs. The purpose is to help you debug production issues without leaving the conversation. You might ask Claude to list the deployments, check the environment's live status, and then pull the HTTP logs so you can look through them together. The connector's tools include `list-projects`, `list-services`, `list-deployments`, `get-status` and `get-logs`.